**A worked example of summarizing a long PDF through the Claude API**

A developer who wants to hand Claude a long PDF from code and get a summary back, much as a person does by uploading a file in Claude.ai, has an Anthropic example to follow. That example recreates the Claude.ai upload experience with Claude API calls written in Python and proves it out on a lengthy document. It appears in the Claude Cookbook under the title "Uploading" PDFs to Claude via the API, with a publication date of August 15, 2023.